**Q: Half my calendar invites have nothing in the description. If crm-autopilot logs one of those to HubSpot, the call body just ends up blank and I never hear about it, right?**

No, on both counts. In the log-call example for the crm-autopilot skill in Anthropic's small-business plugin, the calendar event has no description, so the HubSpot call activity's body property, `hs_call_body`, is filled with a placeholder: "Meeting held; notes to be added." The placeholder is also surfaced to the user so they know to add detail. The final report includes this line:

> "Call body is a placeholder — add your notes if you want them on the deal timeline."

The call still gets logged with its title, duration and time, and adding notes afterward is left to the user.